**Q: I import from `@anthropic-ai/claude-agent-sdk/core`. Is `prewarm()` available there, and is it stable?**

It is available from version 0.3.314, when the Claude Agent SDK for TypeScript added `prewarm()` to the `@anthropic-ai/claude-agent-sdk/core` entry point. It was marked alpha in that release.

```ts
import { prewarm } from "@anthropic-ai/claude-agent-sdk/core";
```

Later releases changed how `prewarm()` handles options, together with `query()` and `startup()`. Version 0.3.327 made a breaking change that refuses options that can't be sent to Claude Code, such as an agent with a circular or BigInt field. Version 0.3.349 made the functions copy the options a session is sent, so later changes to those objects are not sent.